Cross-interview analysis is the step that the synthesize-research skill, in Anthropic's product-management plugin (anthropics/knowledge-work-plugins repository), places after individual interviews have been processed. It tells Claude to look for observations that appear across multiple participants, note how many participants mentioned each theme, and identify whether different types of users show different patterns. Claude also surfaces contradictions, since disagreement between participants often reveals meaningful segments, and finds surprises that challenged prior assumptions.